**Every token gets a `401` from an MCP server**

When a protected Model Context Protocol (MCP) server rejects all tokens with `401`, first see whether a test token is a JWT; if not, the server needs to handle it as an opaque token. Compare the clocks of the MCP server and the authorization server, which should agree. Then decode the token and look for exact matches. The expected audience (`http://localhost:3000/mcp` in the MCP authorization guide's examples) belongs in `aud`, and the configured `ISSUER` value must be identical to `iss`.